**Example: `SubagentStart` with a matcher, `SubagentStop` without one**

This Claude Code `settings.json` configuration uses both subagent lifecycle events. The `SubagentStart` entry has the matcher `db-agent`, so `./scripts/setup-db-connection.sh` runs only when the `db-agent` subagent starts. The `SubagentStop` entry has no matcher, so `./scripts/cleanup-db-connection.sh` runs when subagents stop and isn't limited to `db-agent`.

```json
{
  "hooks": {
    "SubagentStart": [
      {
        "matcher": "db-agent",
        "hooks": [
          { "type": "command", "command": "./scripts/setup-db-connection.sh" }
        ]
      }
    ],
    "SubagentStop": [
      {
        "hooks": [
          { "type": "command", "command": "./scripts/cleanup-db-connection.sh" }
        ]
      }
    ]
  }
}
```